# Changing one region's storage bucket without touching the others

A publishing house uses Claude on Google Cloud's Agent Platform in several regions. Its systems administrator, Tomasz, has created a new storage bucket and wants one region to use it. He worries that he must resend every other setting, or risk wiping them.

He does not have to. The beta Claude API endpoint "Update Google-Managed Project Data Controls" handles the change:

```
POST /v1/organizations/providers/google/projects/{project_number}/data_controls
```

This endpoint turns a control on or off, or changes the encryption key or storage bucket set for a region. Controls and regions left out of the request stay as they are. Tomasz therefore puts his Google Cloud project's number in place of `{project_number}` and includes only the region whose bucket he is changing. The remaining regions keep their keys and buckets. A `GET` on the same path shows him the project's keys, buckets and each region's status.